**`reached its time limit` in Claude Code login messages**

The phrase `reached its time limit` shows up in Claude Code's login-expired errors on v2.1.318 or later. It indicates that the saved claude.ai login ended because it hit its time limit. Two messages switch to this wording: the `/login` message, which otherwise reads `Login expired · Please run /login`, and the message for non-interactive mode (`-p`), which otherwise starts `Failed to authenticate: OAuth session expired and could not be refreshed`. Signing in again with `/login` is the fix.